**Telling pass from fail when testing Claude API federation on k3s**

An engineer has deployed a pod on a self-managed k3s cluster and wants to know whether it can authenticate to the Claude API with its service account token. Two outcomes are recognizable. A credential prefixed `sk-ant-oat01-`, accompanied by a lifetime counted in seconds, means the setup works; these are the `access_token` and `expires_in` values. An opaque `401` reading `Authentication failed`, typed `authentication_error`, means the request was refused. Both outcomes come from the token exchange step of Workload Identity Federation (WIF).